**Stream ended, so the agent's turn is done?**

*Rust SDK, Claude Managed Agents. My loop over `stream.try_next()` exited. Safe to treat the turn as finished?*

Not on that evidence alone. A session's event stream, opened through `client.beta().sessions().events()` in the beta API, can end while the agent's turn is still going, and `try_next()` can also fail partway through. Look at the events to decide. A loop can stop on `SessionStatusTerminated`, or on `SessionStatusIdle` when `idle.stop_reason.kind()` is something other than `"requires_action"`. If the stream closed or failed before you saw such an event, open it again, read the session's history with `events.list(&session.id).auto_pager()` (where `events` is `client.beta().sessions().events()`), and skip the event IDs that you have handled.